A Claude for Government member who keeps Claude Desktop open won't see most Config changes until the application restarts. Only a few settings, the **Claude Desktop banner** among them, apply while it is running, and that holds for version 2.2553.0 and later. For changes that need a restart, Claude Desktop shows a prompt at first. The restart becomes required after the **Restart deadline for configuration changes** has passed.